A first-year student gets stuck on an assignment at 1 a.m., long after office hours have ended, and her professor will not see an email until morning. She wants help that is tied to her own course.

Praxis AI builds tools for this gap. Praxis is a small North American education company led by CEO David James Clarke IV. It uses Claude in Amazon Bedrock to create digital twins of professors, which are AI-powered virtual teaching assistants. According to Anthropic's case study on Praxis, the twins give higher-education students personalized, round-the-clock support. The same arrangement eases the burden on faculty. For the student, the practical result is that she can put her question to her professor's digital twin at the hour she is working.